**What the MCP Inspector can do once connected**

The MCP Inspector is a testing tool that developers run on their own computers. After it connects to an MCP server, it offers four abilities. It lists the server's tools. It calls any tool with inputs the developer chooses. It shows exactly what the server sends back. It also displays the server's log, which helps when a call fails.